The prune, as configured in Anthropic's Claude Sonnet 5 triage measurement of August 19, 2026, rewrote search results only when they exceeded 2,000 characters. No result on the 20-issue job was over that size, so nothing was rewritten there. The long job was different: adding the prune lowered cost by 39% compared with the same job with no lever. That saving came even though the portion of prompt tokens read from the prompt cache dropped to 85%, from 95% with no lever.